# Design Note: What Admins Decide in Claude Tag

Claude Tag puts Claude to work in a Slack workspace. This note lists the parts that depend on an admin, organized around one rule: where a user tags Claude determines whose tools it uses and who sees the result. Channels are for shared team work, one-to-one DMs are for personal tasks, and group DMs are for shared work among a few people without creating a channel.

## Availability

Two roles are involved. A Slack admin installs the Claude app, and until that is done, typing `@Claude` doesn't show Claude with an **APP** badge in the suggestion list. A Claude organization admin enables Claude Tag for a channel. A mention that sends but gets no reply signals that this setup is unfinished for the channel.

## Who can ask, and who pays

People can tag Claude in a channel without a Claude account by default, and the organization is billed for the work. An admin can narrow this by restricting who can invoke Claude. Group DM work also bills to the organization, and there Claude uses the access an admin set for the workspace and the organization.

## Models and channel behavior

Admins set the default model for each channel, and users can choose a different one. The footer under every reply names the model that handled it. In a channel, the footer also has a **Configure** link, which opens tailoring for how Claude works in that channel. The link does not appear on replies in DMs or in org-shared channels.